**`max_retries` on the `anthropic.Anthropic` client**

`max_retries` sets how many times the Anthropic Python SDK automatically retries a failed request, and its default is 2. The Claude Cookbook's agentic search harness raises it to 20 for full benchmark runs such as DeepSearchQA and BrowseComp. The reason is scoring: with a larger retry allowance, a brief overload in the middle of the run doesn't cause a question to be scored as zero. The value is passed when the client is created:

```python
client = anthropic.Anthropic(
    max_retries=20,
    timeout=anthropic.Timeout(5.0, read=3600.0, write=600.0, pool=600.0),
)
```